**Deliverables from the equity-research earnings command: one file or more?**

Two outputs. The final step of the earnings command in Anthropic's anthropics/financial-services repository, Step 4 "Deliver Output," tells Claude to provide a DOCX report and a summary. The DOCX is the earnings update itself, running 8-12 pages. The summary highlights three things: the beat or miss on key metrics, any guidance changes, and the thesis impact, meaning the effect of the results on the investment thesis, rated as positive, negative or neutral. A quality checklist, which includes stating the rating and price target upfront, applies before delivery.